# Forum thread: tracing Claude 4.x models from Java and Rust

**tomasz_w:** We run `claude-haiku-4-5-20251001` from a Java service and `claude-sonnet-4-6` from a Rust worker. I want the Anthropic SDK's OpenTelemetry spans for our Claude requests. Do we have to change models first? Neither codebase has OpenTelemetry.

**priya.n:** No model change is needed, since both are supported. Four Opus 4 versions are covered as well: `claude-opus-4-8`, `claude-opus-4-7`, `claude-opus-4-6` and `claude-opus-4-5-20251101`. The versions to check are in your dependencies.

**tomasz_w:** Gradle already declares the Java SDK, from a while back.

**priya.n:** Then update that line. The minimum is 3.27.0, and anything later qualifies:

```kotlin
implementation("com.anthropic:anthropic-java:3.27.0")
```

As you have no OpenTelemetry SDK, add `io.opentelemetry:opentelemetry-sdk` plus `io.opentelemetry:opentelemetry-exporter-logging`. The second one is the console exporter, which prints spans (one record per traced operation). Take the newest version of each from Maven Central.

**tomasz_w:** Newest OpenTelemetry for Rust too, then?

**priya.n:** Rust follows a different rule. You add the SDK with a feature that has a version in its name, and your OpenTelemetry crates must be that version:

```bash
cargo add anthropic --features opentelemetry-0_33
cargo add opentelemetry@0.33 opentelemetry_sdk@0.33 opentelemetry-stdout@0.33
```

**tomasz_w:** So Java has a floor for the Anthropic SDK and takes the latest OpenTelemetry artifacts, while Rust ties its three crates to 0.33 because of `opentelemetry-0_33`.

**priya.n:** Correct. For other readers: the OpenTelemetry installs in both languages apply only to applications that don't use the OpenTelemetry SDK yet.